Roles and grants are the mechanisms that open a customer-owned bucket to Anthropic in Enterprise Frontier Safeguards (EFS), a beta offering. Which one does the work depends on the provider. With Amazon S3, the customer creates roles, and those roles give Anthropic access. With Google Cloud Storage, the customer creates custom roles and also grants to Anthropic's accounts, and access comes from the grants.